An operations lead, Simone, looks after developers who sign in to Claude Code through the company's Claude apps gateway. Their error reports use unfamiliar lowercase wording, and she wants to sort them before escalating.

On a Claude apps gateway session, Claude Code can show upstream error messages, which name the upstream behind the gateway in their text:

- `upstream rejected the request`
- `request too large for this upstream`
- `upstream rate limit exceeded`
- `all upstreams failed (N attempted)`, where N is the number attempted

One gateway message belongs elsewhere. `capability_rejected: prompt_too_long` also appears on a Claude apps gateway session, but it is a request error, in the same group as `Prompt is too long`.

Simone files the four messages above under upstream errors and sends `capability_rejected: prompt_too_long` to request error troubleshooting.